**Q: I'm new to enterprise AI and keep hearing it described as a "thought partner." How are big companies actually putting it to use?**

Mostly as a workhorse, according to the 2026 State of AI Agents Report. Drawing on Anthropic's 2025 Economic Index, the report concludes that enterprises are "delegating, not collaborating." In its words, they are embedding AI into workflows "as a workhorse, not necessarily as a thought partner." The report says that its own survey aligns with this pattern: 97% of respondents expected increased efficiency gains from their agentic deployments over the next 12 months. That 97% figure records what respondents expected to happen, not gains that had already been measured.